**`Mcp-Name` header (MCP Streamable HTTP)**

`Mcp-Name` is a request header in the Streamable HTTP transport of the Model Context Protocol (MCP), revision 2026-07-28. It mirrors `params.name` or `params.uri` from the JSON-RPC body, and it is REQUIRED for three methods: `tools/call`, `resources/read` and `prompts/get`. A call to a tool named `get_weather` sends `Mcp-Name: get_weather`.

When the source value cannot be safely represented as a plain ASCII header value, the client MUST encode it in the Base64 sentinel format, which wraps the Base64 of the UTF-8 value in fixed markers:

```text
Mcp-Name: =?base64?{Base64EncodedValue}?=
```